**Q: My Claude app drafts emails. There's no right answer and no earlier version to compare with. How do I get a score?**

Use a model-graded pointwise rubric. This is a second Claude call that reads the input, a single output and a rubric (your written quality criteria), then returns a score with a short explanation.

The method fits when you have no baseline to compare against, or when you want an absolute number per case and not a win rate. It suits open-ended outputs such as summaries, explanations and drafted emails, where no single answer is correct but clear quality criteria exist. Choose a judge model that is not the exact model drafting the emails.